An IT generalist at a plastics plant ran the new connection against the sample responses in the vendor's documentation, and everything parsed. He would like to call it finished.

Step 10 of the custom-connector skill in the Claude for Manufacturing plugin does not accept that as a test. It holds that "Vendor example payloads prove nothing," because customized fields are the norm in manufacturing, and a vendor's sample is not the plant's own data.

The skill instead tells Claude to do three things: pull actual records from the customer's system, display them, and ask whether anything expected is missing. The closing question has a specific job. According to the skill, it "is what catches the field that quietly wasn't mapped." At this plant, that means showing real records and asking the person looking at them what should be there and is not.